**My MCP server is remote and wants a bearer token. I assume I pass that to the mcp-builder evaluation script with `-e`, like any other secret?**

No, `-e` is listed among the stdio options, which apply when the script launches a local server. For the `sse` and `http` transports, `scripts/evaluation.py` in the mcp-builder skill (Anthropic's anthropics/skills repository) offers two options. `-u`/`--url` gives the MCP server URL, and `-H`/`--header` gives HTTP headers in `'Key: Value'` format. A bearer token travels as an `Authorization` header:

```bash
python scripts/evaluation.py \
  -t sse \
  -u https://example.com/mcp \
  -H "Authorization: Bearer token123" \
  -H "X-Custom-Header: value" \
  evaluation.xml
```

With either of these transports, the server must already be running before the evaluation starts.